**Q: If I ask Claude about a trucking company through the FlitIQ plugin, do I get the insurer's name and policy detail, and not just a safety score?**

Yes. The Claude marketplace listing for FlitIQ — FMCSA Carrier Intelligence says that its MCP plugin supplies real insurance carrier names and policy detail, covering BIPD primary/excess, cargo, and trust. Insurance is one of six categories of data that the plugin gives Claude:

- carrier identity
- CSA BASIC scores, which are the safety scores
- insurance carrier names and policy detail
- recent inspections
- recent crashes
- per-docket operating authority

The FlitIQ web and iOS apps use this same data. Using the plugin requires a FlitIQ Pro or Team subscription.